**Newbie here. Why do some of my linked customers have a refresh token while others don't, and what do I do for those without one?**

The scope that the customer approved explains it. A Linked billing connection in Claude Platform OAuth (beta) has a refresh token only when the approval included `offline_access`.

For a connection without one, a new access token comes from a new approval. Leave the customer linked and send them to approve again with the same `scope`.

One case is different. A fresh approval doesn't revoke the earlier access token, so if that token leaked, unlink the customer before they approve. The unlink makes the connection's tokens stop working, and it also halts new requests that bill the customer until you exchange the new code.